The Life Sciences Marketplace (anthropics/life-sciences) is set up in Claude Code in two steps. First the marketplace itself is added, and then individual skills, which are domain-specific workflows, are installed by plugin ID. Each ID is the skill's name followed by `@life-sciences`. The Quick Start in the README shows these commands:

```bash
# Add the marketplace
/plugin marketplace add anthropics/life-sciences

# Install skills
/plugin install clinical-trial-protocol@life-sciences
/plugin install scientific-problem-selection@life-sciences
/plugin install binder-gauntlet@life-sciences
```